**Found a bug in retries in the Anthropic Python SDK, and a colleague has a response that won't parse. Where do these get fixed?**

Upstream in both cases, according to the CLAUDE.md of anthropic-sdk-python, because most of the SDK is generated from the OpenAPI spec. Broken generated plumbing, which covers retries, SSE parsing and serialization, counts as a generator bug. Your colleague's case is classed differently: a real response that the generated types can't parse is a spec bug. The same ownership explains a detail in the tests, where the model name used in `tests/api_resources/` comes from the spec's `example`.